MCP tools, the functions that a Model Context Protocol server makes available for Claude to call, are the primitive to use for giving Claude additional capabilities. A JavaScript execution tool shows the idea. With such a tool available, a request to calculate the square root of 3 using JavaScript leads Claude to decide automatically to use it, so that the answer is accurate.